Input token counts in a multi-turn Claude API conversation can be larger than the visible history suggests. One cause is reasoning carried over from previous turns: it is charged as input, and it is measured at its complete length even if the developer only saw a short summary. These carried-over items are earlier thinking blocks. The model in use determines which of them stay in the context, and those removed by the API, whether stripped or dropped, are left off the bill.